The setup script at a self-storage company fails with missing-module errors whenever a new teammate tries the chatbot prototype. Each developer has been installing libraries one at a time, guessing from the error messages, and one person pasted a secret key straight into a file.

The prototype follows Anthropic's customer support agent guide for Claude Platform, which has short, fixed prerequisites. It needs Python 3.10 or later and three Python packages, installed in one command:

```bash
pip install anthropic streamlit python-dotenv
```

The guide also requires a Claude API key, which is set as the `ANTHROPIC_API_KEY` environment variable. The team can put these three requirements at the top of its onboarding notes: the minimum Python version, the install line for `anthropic`, `streamlit` and `python-dotenv`, and the name of the variable that holds the key.